Among professions that have embraced AI, "it probably goes: programmers, engineers, and then educators – which is remarkable and largely unreported," according to Adeel Khan. He offered the ranking alongside his view that, coding assistant tools aside, his company's product may be "the most used domain-specific AI tool in the world." Khan also called it "the fastest growing technology platform for schools ever." These are his own claims, quoted in Anthropic's case study of MagicSchool, the K-12 AI copilot that he founded.